**I nested `effort` inside the `thinking` object, since it controls thinking. Is that where the Claude Messages API expects it?**

No, `effort` lives in a separate request field called `output_config`. It steers how deeply Claude thinks in adaptive mode, where Claude decides when and how much to think and no token budget is involved. A correct request body for Claude Opus 5.6 looks like this:

```json
{
  "model": "claude-opus-5-6",
  "max_tokens": 16000,
  "thinking": {"type": "adaptive"},
  "output_config": {"effort": "medium"},
  "messages": [{"role": "user", "content": "Review this caching design."}]
}
```

Five levels exist. Going from the least thinking to the most, they are `low`, `medium`, `high`, `xhigh` and `max`. The last two are model-dependent, so confirm that your model supports `xhigh` or `max` before you send either one.